A logistics coordinator at a small ceramics exporter wants to try a supply chain design tool with Claude. Before he clicks anything, he wants to know whether he must pay first, how he logs in, and where his company's models are kept.

The Optilogic listing in the Claude Marketplace answers all three questions. Using Optilogic with Claude requires an Optilogic account, and that account can be free or paid, so a paid plan is not a condition of connecting. For the login, he is redirected to Optilogic to sign in and authorize access. On where his work is kept, the listing states: "Your data and models stay secure and isolated in your own account." The marketplace page has an Add to Claude button for adding the integration.